**Key and location constraints for an EFS bucket**

`constraints/cloudkms.allowedProtectionLevels`, `constraints/gcp.restrictCmekCryptoKeyProjects` and `constraints/gcp.resourceLocations` are Google Cloud organization policies that each have to allow one thing for customer-owned storage in Enterprise Frontier Safeguards (EFS, beta). The first must allow `HSM`, the protection level of the Cloud KMS key that encrypts the bucket. The second must allow the bucket's project. The third must allow the region where the bucket lives.